The OAuth endpoints and parameters reference for Claude Platform covers three subjects: endpoints, client authentication, and errors. It applies to signing in with Claude, the feature that lets people use a Claude account to sign up for or log in to another company's application, because that feature is built on Claude Platform OAuth. One registered OAuth app serves both the company's connector in Claude and its product. The feature is prerelease software offered as a Beta Service, and its endpoints and parameters can change during the beta.